Halfway through tidying up his chat bot, a wedding photographer named Jonas notices that a client's phone number is wrong in his GoHighLevel contacts. The fix has nothing to do with bots, and he wonders whether the plugin he added to Claude can handle it.

That plugin, MakeBox's AI Agents for GoHighLevel, has one skill for such cases: `more-gohighlevel-tools`. It reads or changes any part of GoHighLevel other than AI agents, and it shows everything MakeBox can do there. It is meant for use when no other installed skill fits.

Jonas's request meets that condition, since the plugin's other seven skills deal with AI agents. Contacts are also among the areas the plugin's listing names for its more than 700 actions, along with conversations, calendars, deals, workflows, invoices, emails and social posts.